Yuki's hardened test container doesn't let programs run from `/tmp`. Her network test for Claude Code self-hosted runners quits with `Set TMPDIR to a folder where a copy of ping can run`.

The message comes from `egress-check.sh`, the egress check script for runners behind the self-hosted Agent Proxy, which is in public beta. To check that ping is blocked, it runs a copy of `ping` from a temporary folder under `TMPDIR`, because a copy has no file capabilities and can start without privileges:

```bash
export TMPDIR=/tmp

tmp=$(mktemp -d) && trap 'rm -rf "$tmp"' EXIT && cp "$(command -v ping)" "$tmp/ping" && "$tmp/ping" -V >/dev/null ||
  { echo 'Set TMPDIR to a folder where a copy of ping can run' >&2; exit 2; }
```

If the copy can't run, the script exits with status 2. Yuki edits the `export TMPDIR=/tmp` line to name a folder where it can.